# How to match an init script to a Compliance API environment event

An environment hosted by Anthropic can have an init script, which Claude Code calls the setup script. The Compliance API activity feed (`GET /v1/compliance/activities`) never records the script text. It records a fingerprint and a size, which let an auditor match an event to the live script.

1. **Pick an event that has `config`.** Use `environment_created` for the configuration at creation, or `environment_deleted` for the configuration at the time of deletion. Skip `environment_archived`, which carries no `config`.

2. **Check the config type.** Only `anthropic_cloud` summarizes settings such as the init script, networking mode, allowlist size, and variable and package counts. A `byoc` or `bridge` config lists only `type`, so there is nothing to compare.

3. **Hash your copy and compare.** `init_script_sha256` is the SHA-256 digest of the script's UTF-8 bytes, in lowercase hex.

```python
import hashlib

def script_matches(activity: dict, script: str):
    config = activity["config"]
    if config.get("type") != "anthropic_cloud":
        return None  # no init script summary
    recorded = config.get("init_script_sha256")
    if recorded is None:
        return None  # digest not recorded
    return hashlib.sha256(script.encode("utf-8")).hexdigest() == recorded
```

4. **Handle environments with no script.** In that case the digest is that of the empty string and `init_script_size_bytes` is 0. Calling `script_matches(activity, "")` returns `True` for such a record.

5. **Treat a missing digest as unknown.** `init_script_sha256` and `init_script_size_bytes` may be absent on activities recorded before those fields were introduced, and the same holds for `num_environment_variables` and `num_packages`. An absent digest does not show that the script was empty, which is why the Python function returns `None` there.